The volume graph is one of three fixed chart shapes in `references/charts.md`, the charts reference of the claude-tag-oncall plugin, which holds oncall skills for @Claude Tag in Slack. It plots a single metric over time, and that metric is the one the incident moved. The reference names three questions the graph serves: "how big is the incident", "did the fix help" and "is traffic back to normal".